**Default** is the first cloud environment for Claude Code cloud sessions, meaning the saved configuration for network access and session startup. It uses **Limited** network access, under which sessions reach common package registries and other allowlisted domains. A first project can use it unchanged. To change the network access, add environment variables, or run a setup script before sessions start, edit **Default** or create additional environments.